**Naming patterns for `402` and `403` errors by language**

To catch a `402` or `403` from a linked billing request (Claude Platform OAuth, beta), you need the class name that your Anthropic SDK uses. Java and PHP end theirs in `Exception`: `PaymentRequiredException` and `PermissionDeniedException`. C# says `AnthropicPaymentRequiredException` for `402` and switches vocabulary for `403` with `AnthropicForbiddenException`. Ruby puts `Anthropic::Errors::` in front of the base names, while Go returns `*anthropic.Error` for any status. Those base names are `PaymentRequiredError` for `402` and `PermissionDeniedError` for `403`.